Protection against phishing that arrives over multiple channels, along with impersonation and fraud, is the stated purpose of one product on Claude Marketplace. The product's listing says this protection covers brands and AI agents as well as people, and it files the work under the term Social Engineering Defense. That product is Doppel, an agentic platform that is powered by Claude.